**Edited my plan in the Claude Cookbook test-case notebook. How do I regenerate from it without the old test case tagging along?**

Empty the example list and keep the plan. In the Python notebook "Generate synthetic test data for your prompt template", which calls `claude-sonnet-5-5`, the step is two lines:

```python
USER_EXAMPLES = []
result = get_test_data(prompt_template, USER_EXAMPLES, planning_text)
```

`USER_EXAMPLES` holds the test cases collected so far, so resetting it drops the one produced before your edit. `planning_text` is left alone: it still holds your edited version of Claude's plan for creating realistic variable values. The notebook's `get_test_data` helper appends that plan to the prompt and tells Claude to follow it rather than write a new one.